A colleague merged a fix to the API style guide on Monday, yet on Wednesday Claude still quotes the old rules to Tomás in his Cowork project. The guide came into the project from a GitHub repository, which is possible because his organization deploys Claude Desktop with its own model provider and has set up the GitHub connector.

The files in the project are copies on his computer, and they don't update by themselves. Tomás chooses **Sync now** to get the newest version.

He had also asked Claude to edit one of those files. A copy that he or Claude changed stays in the project as a file of its own, and **Sync now** puts the repository's version beside it. If his organization had turned on the project coordinator, projects would have neither **GitHub** nor **Sync now**.